**Do I need a crontab on my own server to kick off a Claude Managed Agent every week?** That was my plan, but it feels clumsy.

The timetable can go in the deployment itself. In Claude Managed Agents, a deployment is the YAML definition that launches an agent, and it accepts a `schedule` block with three keys: `type`, `expression` and `timezone`. The Field monitor quickstart, an agent that writes a weekly what-changed brief, uses this one:

```yaml
schedule:
  type: cron
  expression: "0 9 * * 1"
  timezone: America/Los_Angeles
```

`type: cron` says that the expression is in cron syntax. The expression selects minute 0 of hour 9 on weekday 1, so the agent runs on Mondays at 9:00, read in the `America/Los_Angeles` zone.